How can a developer confirm that a migration to version 1.x of the `anthropic` Python SDK missed nothing? Repeat, at the end, the searches that were run before the first edit. If a search for `LegacyAPIResponse` still finds an import of the removed class, for instance, some work remains. The results of that opening round of searches are also what guided the edits one by one, which is the reason to save the hit list when upgrading from 0.x.